While reviewing a fleet-dispatch service written in Go, a maintainer finds that the Claude integration turns on remote tool access with an SDK constant ending in `2025_04_04`. The service lets dispatchers ask about van locations, which live on a remote MCP server, a hosted server that exposes tools.

That older `...2025_04_04` constant is deprecated. The Claude Go SDK enables the MCP connector, the beta Messages API feature through which Anthropic connects to the server on its side, with this typed constant:

```go
anthropic.AnthropicBetaMCPClient2025_11_20
```

It corresponds to the beta flag `mcp-client-2025-11-20`. After replacing the constant, the maintainer checks that the request carries both required parameters: `mcp_servers` with the van-tracking server's definition, and `tools` with an `mcp_toolset` entry whose `mcp_server_name` matches that server's `name`.